**The `broker` sign-in flow in Claude Code in the terminal**

`broker` is a sign-in flow that relies on the OS identity broker, which Claude Code in the terminal can't use. With in-app Workforce Identity or Entra ID sign-in on this flow, Claude Code still uses the organization's Enterprise Admin Console connection, but the developer's own Google Cloud or Azure credentials sign model requests until the admin allows browser sign-in. After the admin allows it, Claude Code 2.1.345 and later signs developers in with the browser.